A file at `~/.claude/plugins/config/claude-for-legal/law-student/exam-forecasts/[class]/forecast-[YYYY-MM-DD].md` holds a law student's saved exam forecast, with the class as the folder name and the date in the file name. Its contents are presented as a heuristic for weighting study time rather than as a statement of what the exam will contain. The file is the final output of exam-forecast, the skill in Anthropic's claude-for-legal law-student plugin that analyzes a professor's past exams.